A hardware manufacturer's sync job copies cost codes from its accounting system onto claude.ai projects. It succeeds across the board except for one project, which returns a `404` error on every run. The developer has checked the ID, and the team that owns the project confirms it's in daily use. They mention that it's protected with trusted devices.

That protection explains the error. The job uses the Admin API for project tags, the labels such as `cost_code` = `CC-4410` that group Claude Enterprise usage and cost. The API is in beta for eligible Claude Enterprise organizations, and its project tag endpoints return `404` for requests about a project protected with trusted devices.

The developer can stop looking for a typo in the ID. The job should record this project as one the project tag endpoints don't reach, then carry on with the remaining projects on its list.